**I'm new to this and staring at a blank page. How am I supposed to start the AI value document in the educators course? Do I write it all by hand?**

You don't start from nothing, and AI does the first draft. In Claude Academy's AI Fluency for K-12 Educators course, Lesson 8 has you pull up your context document. You began it in the lesson The 4D Framework and added your ethical commitments to it in the lesson Ethics & responsible AI use. Give that document to AI and ask for a short, clean AI value document with three sections: Intentions, Principles, and Boundaries. Once the draft comes back, you read it carefully and revise it until it sounds like you.